**testdino-health: using the `health` response**

`testdino-health`, a skill in the TestDino plugin in the anthropics/claude-plugins-community repository, tells Claude what to do with the response of TestDino's `health` tool, which confirms organization access and project access along with connection status. First, Claude is to extract the correct organization and project from that response. Second, it is to reuse the chosen `projectId`, the value identifying the TestDino project, for the rest of the conversation.